The `slab/` list command doubles as the check that writes have ended after you move workspaces off a customer-owned Google Cloud bucket in Enterprise Frontier Safeguards (EFS, in beta). Objects under `slab/` are how arriving Sealed Safety Data shows up. Send test requests with no sensitive data from each workspace, then run the command with `--recursive --long`, using your own bucket name and organization ID:

```bash
gcloud storage ls --recursive --long gs://acme-claude-retention/8a3f2c1e-5b7d-4e9a-a1c6-2f4e8d0b7c35/safeguards-data/slab/
```

Keep running it until no new objects arrive.